**Q: Is the customer-escalation skill in Anthropic's customer-support plugin only for bugs? I assumed an angry customer with no technical defect wouldn't qualify.**

No, bugs are only one of four situations it is meant for. The customer-escalation skill, part of the customer-support plugin in the anthropics/knowledge-work-plugins repository, is intended for these cases:

- A bug needs engineering attention beyond normal support.
- Multiple customers report the same issue.
- A customer is threatening to churn, meaning they may leave.
- An issue has sat unresolved past its SLA (service-level agreement).

A churn threat therefore counts without any defect. One of the skill's own usage examples is `/customer-escalation Customer threatening to churn over missing audit log feature`, which concerns a missing feature.